The founder of a twelve-person marketing studio trusts her team and is tired of signing off on every plugin a copywriter wants to hand to colleagues. She would like people to release their work to the whole studio without waiting for her.

In a Claude Team or Enterprise organization, the **Open** value of the **Publishing** setting removes the human approval step. Members select **Publish to org** on a plugin's page and publish to the organization's library without review. As an Owner, she sets it under **Policy** in **Organization settings**, and it applies to skills too.

One check may remain. Where the organization scans what members publish, a plugin goes live only after the security scan passes. So if a copywriter publishes under **Open** and colleagues don't see the plugin yet, a scan that hasn't passed can be the reason.